**After archiving a credential in my Claude Managed Agents vault, I can still see its MCP server URL on the record. Did the token really get wiped?**

Yes. Archiving a single credential in a Claude Managed Agents vault (beta) purges the secret payload:

```
POST /v1/vaults/{id}/credentials/{cred_id}/archive
```

What you still see is the credential key, the field that identifies the credential. For an MCP credential the key is `mcp_server_url`; the other kind of key is `secret_name`. The key stays visible after archiving, and it is also freed, so a replacement credential can use the same value. This is how you change structural fields that are locked after creation (`mcp_server_url`, `secret_name`, `token_endpoint`, `client_id`): archive the old credential, then create a new one.